An online shop owner plans a seasonal sale around a product video that was pulled after a copyright complaint. He wants to know when the video could return if he contests the removal. The counter-notice gate in the takedown skill of Anthropic's claude-for-legal ip-legal plugin, a warning shown before delivery in `--counter` mode, describes two outcomes.

If the original claimant files suit within 10–14 business days after the DMCA counter-notice, the content stays down pending the suit; the gate cites 17 U.S.C. §512(g)(2)(C). If the claimant does not sue within that window, the host must restore the content within 14 business days of the counter-notice. The return date for the shop's video therefore depends on the claimant's choice. After submission, the skill's record calendars the watch window's end date, with one plan for restoration and another for a suit.